# Test plan: a library-lookup agent on Claude through the OpenAI SDK

**Scope.** The agent searches a book catalog with tools, which are functions that the model can ask the application to run. It will call Claude through Anthropic's OpenAI SDK compatibility layer. Each case lists the expected outcome.

| Case | Input | Expected result |
| --- | --- | --- |
| 1 | Tool with `name`, `description`, `parameters` | All three are fully supported |
| 2 | Same tool with `strict` | `strict` is ignored, and arguments may not match the schema |
| 3 | Definition moved to `functions` | Same support as cases 1 and 2 |
| 4 | `parallel_tool_calls` set | Fully supported |
| 5 | `tool_choice` of `"required"` or a named function | 400 error on some models, where `"auto"` is the fix |
| 6 | History with assistant `tool_calls` or `function_call` | Fully supported |
| 7 | `tool` message with `tool_call_id` and `name` | The ID is supported and `name` is ignored |
| 8 | `function` message | `name` is required, but its value is ignored |

**Result formats.** Run case 7 twice, once with string `content` and once with an array of `text` parts. Both are valid for `tool` messages, as they are for `user` and `assistant` messages. Case 8 uses a string, the form that `function` messages accept.

**History cleanup.** Old `assistant` turns may hold `refusal` parts or `refusal` and `audio` fields. The layer ignores them. It also ignores `name` on `developer`, `system` and `user` messages.

**Follow-up.** OpenAI has deprecated `functions` and recommends `tools`. If case 2 shows malformed arguments, strict schema validation requires structured outputs on the native Claude API.